**reference.md in the `pdf` skill**

reference.md is a companion file to the `pdf` skill in the research-agent demo of the anthropics/claude-agent-sdk-demos repository. The skill's list of next steps sends the reader there for three things: advanced pypdfium2 usage, JavaScript libraries (pdf-lib is the one named), and troubleshooting guides. Form filling is handled elsewhere, in the skill's forms.md file, so reference.md and forms.md serve different needs.